A Claude skill (a set of custom instructions for a task) can miss the right scope in either direction. "Add meta descriptions" is too narrow, and "Content marketing helper" is too broad. Between them sits "SEO optimization for blog posts," which has enough focus to support specific instructions and enough breadth to be reused. The three examples illustrate the advice to aim for single-purpose skills, which Anthropic gives in its article "How to create Skills: Key steps, limitations, and examples."